An application calling Claude Fable 5 may need a plan for requests that end in a classifier refusal. One option on Claude Platform is to have the refused request tried again on a different Claude model. The parameter that supports this retry is named `fallbacks`, and it is the one to look for when a classifier refusal should lead to a second attempt on another model.